**Q: New to this. Claude Code mentions a "watch" with `/ship` and `/steward`. What's being watched?**

Your pull request. A watch is the ongoing work in which Claude keeps checking the pull request from your Claude Code session. With `/ship`, it follows the review. `/steward` skips the review on a pull request that is already open.

While the watch runs, Claude works on four kinds of things: failing checks, merge conflicts, comments from reviewers, and the findings from its review. It pushes fixes to your branch as it goes. For example, if a check fails on the pull request, Claude works on the failure and pushes a fix.

Run a watch only where you trust everyone who can merge to the base branch or push to your branch, since any of them can run programs on your computer with your credentials.